Between 300 and 360 seconds after the last movement, a stalled tunnel is shut down. The stalls that trigger this are a request that has only partly arrived or is being held back, and a response that its client leaves. Waiting for an answer to a fully received request is allowed. This is how `srt-proxy`, the standalone HTTP proxy of Anthropic's Sandbox Runtime, treats CONNECT tunnels on which traffic has stopped.